Claude for PowerPoint, the add-in that brings Claude into PowerPoint, should be used only with trusted files. The reason is prompt injection: files from external sources can contain hidden instructions that manipulate the add-in. Such instructions can lead it to extract data, modify records, or perform destructive actions that the user never intended.